**Worked example: force-stopping work that a dormant session queued**

An operator runs a self-hosted environment on the Claude API. A session that had been dormant for a long time receives a new message, which queues a work item, meaning a unit of work for that environment. Creating a session would have queued one as well. The environment worker polls for such items and executes them in a self-hosted sandbox.

The message was sent by mistake, and the operator wants the work ended right away. The beta Stop Work endpoint, `POST /v1/environments/{environment_id}/work/{work_id}/stop`, can begin either a graceful or a forced shutdown. The choice rests on `force`, an optional boolean in the body. It defaults to `false`, and `true` stops the work immediately with no graceful shutdown. The operator therefore sends this body:

```json
{"force": true}
```

A 200 response has the shape below. The values are placeholders, and `"queued"` is only a sample `state`.

```json
{
  "id": "id",
  "acknowledged_at": "acknowledged_at",
  "created_at": "created_at",
  "data": {
    "id": "id",
    "type": "session"
  },
  "environment_id": "environment_id",
  "latest_heartbeat_at": "latest_heartbeat_at",
  "metadata": {
    "foo": "string"
  },
  "secret": "secret",
  "started_at": "started_at",
  "state": "queued",
  "stop_requested_at": "stop_requested_at",
  "stopped_at": "stopped_at",
  "type": "work"
}
```

Reading it, the operator finds `type` set to `"work"` at the top level and a `data` object that has its own `id` and the type `"session"`. Two of the six timestamps refer to stopping by name, `stop_requested_at` and `stopped_at`. The other four are `created_at`, `acknowledged_at`, `started_at` and `latest_heartbeat_at`. The remaining fields are `id`, `environment_id`, `state`, `metadata` and `secret`.